In the Anthropic Java SDK, `toolRunner.streaming()` makes the tool runner, the helper that executes the tools Claude asks for, work with streamed replies. Each turn arrives as its own `StreamResponse`, and tool execution carries on as usual. The runner handles damaged calls unevenly. A call that the `max_tokens` limit cut off is skipped, whereas a call whose input is invalid JSON is still executed. Every tool registered with the runner should therefore verify its input itself before doing any work.